**Is "Do not use markdown" the best way to get prose from Claude?**

*I always thought a flat prohibition was the strongest way to control formatting. My prompt to Claude says "Do not use markdown in your response." Is there a better phrasing?*

There is. With current Claude models (including Claude 4.6 and later and Claude Haiku 4.5), a particularly effective way to steer formatting is to say what to do instead of what not to do. Your present instruction names only the thing to avoid:

```text
Do not use markdown in your response
```

Try describing the output you want:

```text
Your response should be composed of smoothly flowing prose paragraphs.
```

The rewritten version states a positive target, flowing paragraphs, where the original only ruled out Markdown syntax. Apply the same rewrite to other formatting rules in your prompt.